`order` is a query parameter on Claude Managed Agents (beta) list endpoints that support sorting, and it takes `asc` or `desc`. The setting is tied to pagination: each cursor, such as a `next_page` value, encodes the `order` of the request that produced it. If a cursor came from a request with `order=desc` and is then passed as `page` together with `order=asc`, the API rejects the call with a 400 error.